A tool interaction has two halves: the call that Claude made, with its parameters, and the result that came back. Tool result clearing in Claude API context editing (beta) removes only the second half unless you configure otherwise, which leaves the original calls in view. Whether the parameters are cleared together with the results depends on `clear_tool_inputs`, an option of the `clear_tool_uses_20250919` strategy whose default value is `false`.